Whenever Aisha clicks on her terminal window to bring it forward, something in Claude Code's fullscreen rendering reacts: the cursor moves, a block of tool output expands, or a link opens. She likes scrolling the conversation with her mouse wheel and doesn't want to give that up.

`CLAUDE_CODE_DISABLE_MOUSE_CLICKS` is the environment variable for this middle ground. Set to `1`, it disables click, drag, and hover handling in fullscreen rendering while mouse-wheel scrolling stays on. It requires Claude Code v2.1.195 or later. In Windows CMD she runs:

```batch
set CLAUDE_CODE_DISABLE_MOUSE_CLICKS=1
claude
```

She should check that `CLAUDE_CODE_DISABLE_MOUSE` isn't set as well. That variable disables mouse tracking in fullscreen rendering, and it takes precedence when both are set.